A support technician at an engineering firm gets two tickets after the GitHub rollout. One analyst has never signed in to GitHub from a terminal. Another, on an old build of the app, doesn't see GitHub at all.

The firm's `managedMcpServers` GitHub entry in Claude Desktop on 3P (third-party) has no `clientId`, so the connector relies on each person's GitHub CLI (`gh`) sign-in. The first analyst has to sign in before pressing **Connect**:

```sh
gh auth login
```

For GitHub Enterprise Server, the command also takes `--hostname`:

```sh
gh auth login --hostname github.example.com
```

The second ticket matches a version limit: older versions of Claude Desktop drop a GitHub entry that has no `clientId`. Administrators should update those devices first, before delivering such an entry.